Deploying an updated proxy address or bypass list in Claude Code's managed settings is only part of rolling out the change to local sessions. Each developer still has to act on their own computer for the new values to apply. Ask them to begin a new local session, but only after they have quit and reopened Claude Desktop.